Years of contracts sit behind the Claude organization of a pharmacy-workflow vendor, including one agreement covering health data and an older arrangement under which nothing is retained. A product manager proposes adding Anthropic's safeguards program right there to avoid a migration.

Those two contracts are a Business Associate Agreement (BAA) with Anthropic and Legacy Zero Data Retention (ZDR). A company that has both should use Enterprise Frontier Safeguards (EFS) in a new organization on Claude Platform, so the proposal doesn't work.

There is also something the vendor must avoid. It should not confirm that its current organization is free of protected health information (PHI). The route makes no difference: the confirmation is off limits in the Verification Portal and equally off limits through the account team. Such a confirmation rules out HIPAA readiness for that organization.